The failure taxonomy sorts the zero scores from an eval into four counts: refusals, harness or serving errors, timeouts, and genuine capability misses. It appears in the final report of `/claude-api hillclimb`, the workflow for iteratively improving a Claude-powered app against an eval, on the condition that the zeros have mixed causes. A single failure rate would hide how many failures fall into each group.